A genealogy service has a website and is launching a companion tablet edition. A product manager proposes registering the tablet edition separately for login with Claude accounts, so each product has its own entry in the Claude Console.

That plan could split people's family trees across duplicate accounts. With signing in with Claude (a Beta Service), the user identifier `sub` is different for every OAuth app, even when the same person signs in. Someone who joined through the website's app would arrive through a second app with an unfamiliar `sub` and could be given a new account.

The service should keep sign-in on one production app for as long as the integration exists. An app can hold more than one redirect URI, the address the browser returns to after sign-in, and another is added on the **Settings** tab followed by **Save changes**.